**Q: SVG stays sharp, so I'd expect the `k12-lesson-differentiation` skill to use the same SVG of a math figure on the worksheet and in a Claude Doc. Does it?**

It uses SVG in only one of those places. On a Design artboard, which is one printed page of the lesson's canvas, the figure goes in as an `<svg>` element. According to Anthropic's skill, a Claude Doc takes an uploaded picture rather than pasted SVG, and an uploaded SVG drops out of the Doc's Word and PDF exports. Claude is therefore told to save a PNG for a Doc. With matplotlib, the same Python-drawn figure can be written in that format:

```python
fig.savefig("figure.png")
```